**The `base64` image source type**

The `base64` source type places encoded image data directly in a Claude Messages API request. Its `source` object has three fields: `type`, `media_type`, and `data`. This Python code downloads a JPEG with `httpx2`, encodes it, decodes the result to a UTF-8 string, and builds the image block:

```python
import base64
import httpx2

image_url = "https://platform.claude.com/docs/images/vision-example.jpg"
image_data = base64.standard_b64encode(httpx2.get(image_url).content).decode("utf-8")

image_block = {
    "type": "image",
    "source": {"type": "base64", "media_type": "image/jpeg", "data": image_data},
}
```